**`Programs.Efs.Status` is `rejected` for two customers in my Go service. One uses EFS, the other gets ZDR. Same action for both?**

Different actions. `Programs.Efs.Status` is the Go and C# name for `programs.efs.status` on a customer's user profile. For the customer on Enterprise Frontier Safeguards (EFS), `rejected` means you move their traffic off EFS, since Anthropic can refuse their requests in a workspace with EFS on once approval is withdrawn. For the customer who gets zero data retention (ZDR) instead of EFS, that step doesn't apply: follow the rules for stopping ZDR. The same ZDR substitution holds when a feature you rely on reads `inactive`, so branch on which arrangement each customer has before acting.